An older pinned dependency can let a half-written tool call reach your function. When a response fails to match its schema, which is rare, models later than Claude 5.5 can end the turn with `schema_enforcement_failed`, and the beta tool runner in the Claude SDKs is meant to skip that turn's tool calls. SDK releases dated before August 26, 2026 can execute them anyway, whether or not the call was complete. Check which release your project installs and upgrade to the newest version of your SDK.